Two routes fall under `skills.update`, a Google Cloud IAM permission on Claude Models on Google Cloud (Anthropic managed):

```
POST /v1/skills/{skill_id}/versions
DELETE /v1/skills/{skill_id}/versions/{version}
```

The first creates a version of a skill and the second deletes one. Despite their names, `skills.create` does not authorize the first route and `skills.delete` does not authorize the second, so a caller who manages versions must hold `skills.update`.